**Where MCP conformance scenarios are written**

Contributors looking for Model Context Protocol (MCP) work beyond edits to the specification, docs or SDKs can write conformance scenarios. These do not live in the specification repository, which holds the specification, the docs and Specification Enhancement Proposals. They have a separate home in the same GitHub organization: the `conformance` repository under `modelcontextprotocol`, found at https://github.com/modelcontextprotocol/conformance.